**Enabling forked subagents on an external build**

Someone running an external build of Claude Code who wants forked subagents can switch them on through the environment. That route opened with release 2.1.117 of Anthropic's coding tool. The feature is opt-in for those builds, and the switch is a single variable given the value 1: `CLAUDE_CODE_FORK_SUBAGENT=1`.